An HVAC dispatch bot makes Claude call a ticket-creation tool on every message. Its developer reasons that a backup model's quirks matter only on the rare day the backup runs.

Server-side fallback (beta, Claude API, header `server-side-fallback-2026-07-01`) doesn't work that way. Before the first model starts, the API validates the request against every model named in the `fallbacks` list. After settings resolve, the request has to be valid as a direct request to each one. Because this bot uses forced tool use, each listed model must accept forced tool use.

Two more rules govern the names. Each must be among the requested model's permitted fallback models. Each must also differ from the requested model and from the other entries once aliases resolve, so an alias that points to the requested model counts as a duplicate.